**Q: I have CITE-seq data and use Anthropic's Bio-Research plugin. Does it have anything on analyzing the RNA and surface proteins together?**

Yes. The Bio-Research plugin lives in Anthropic's knowledge-work-plugins repository on GitHub, and its scvi-tools skill includes a reference file named `citeseq_totalvi.md`. That file covers multi-modal analysis of CITE-seq data, meaning RNA plus surface proteins, using totalVI, a model from scvi-tools. Its path in the repository is `bio-research/skills/scvi-tools/references/citeseq_totalvi.md`.

The reference is organized as numbered steps with Python code. They include loading the data, quality control for RNA and for protein, storing raw counts and selecting highly variable genes, training totalVI, getting the joint latent representation, and producing denoised protein expression.